# Do and don't: setting up Claude Platform user profiles for business customers

On Claude Platform, a user profile is a record for one end customer, created with `POST /v1/user_profiles`. Its ID travels on the Claude API requests you make for that customer. The table pairs the correct practice with a common slip.

| Topic | Do | Don't |
| --- | --- | --- |
| Counting | Create a single profile per company | Create one per employee |
| Sending | Use the company's ID for anyone at the company | Create a profile for your own usage, which needs none |
| Timing | Create the profile before the first request sent with its ID, often at onboarding | Call the create endpoint on each login |
| Storage | Save the returned ID and reuse it | Expect `reference_id` to prevent duplicates |
| `name` | Send the real-world name, or the legal name of a company if you know it | Send an internal nickname |
| `country` | Send the end customer's country | Send your own |

## Why `reference_id` won't deduplicate

`external_user_details.reference_id` holds your own stable identifier for the end customer, such as `cust-8f2a1c`. It doesn't have to be unique, and the create call isn't idempotent. Two calls with an identical `reference_id` therefore leave you with two separate profiles. The guard against duplicates is the ID you stored after the first call.

## When the name can't be shared

`name` is optional. If you can't share the customer's name, leave the field out of the request and send `external_user_details.name_hash`, a hash of the name that you compute yourself.